Mixing $mm and $bn in the same company profile is ruled out, and so is leaving amounts in different currencies. One currency and one scale, either millions or billions of dollars, must run through the whole strip profile. These normalization instructions for Claude come from the research and planning step of fsi-strip-profile, which Anthropic includes in the investment-banking plugin of its GitHub repository anthropics/financial-services.